**My understanding is that the threads in a redesigned Claude Code project actually open PRs and run my test suite. Is that right?**

Yes. According to Anthropic's September 17, 2026 beta announcement, the parallel threads in a redesigned Claude Code project open pull requests and run your tests. The threads are one stage of a larger sequence that Claude manages: it first scopes the request you describe, then runs the threads in parallel, then reviews what comes back from them and assembles the result. The beta started with select Pro and Max Claude Code users.